**Helping Claude understand your organization through a plugin**

For Claude to understand a specific organization, someone has to supply three kinds of information: the terms the company uses, how the company is structured, and the processes it follows. With the plugins that Anthropic publishes in anthropics/knowledge-work-plugins, a team provides this by writing it into the files holding a plugin's skills, which are the domain knowledge Claude applies on its own when relevant. Those files are found here:

```
plugin-name/
└── skills/                      # Domain knowledge Claude draws on automatically
```

Anthropic's name for this step is adding company context.